**The MVP stage as evidence-gathering**

Anthropic's guide "The Founder's Playbook: Building an AI-Native Startup" disputes a common view of the minimum viable product (MVP) stage. Many founders treat it as a construction phase, but the guide says it remains fundamentally an evidence-gathering exercise. What changes is the subject of the evidence, which moves from the problem space to the solution. The question is whether a real, identifiable group of people finds the solution valuable enough to use it, return to it, pay for it and/or tell others about it.

The guide derives three goals for the stage. The first is to translate a validated problem into a working product that real users will actually use. That product is the smallest, most focused iteration of the idea that generates real evidence of product-market fit, and it is not the full version with every roadmap feature.

A second goal, which the guide ranks as equally important, is to move fast without accruing the kind of technical debt that compounds. The third is to invest in persistent context from day one. Founders who skip specs, architectural decisions and context files such as CLAUDE.md, a project-level instruction file for Claude Code, hit what the guide calls a predictable wall: every new session requires re-explaining the codebase, and AI-generated changes drift from the original vision.

The stage ends on evidence as well. Its exit condition is genuine evidence of product-market fit, meaning proof that a specific, identifiable group of users has found the product valuable enough to return to it (retention), pay for it (revenue) or tell others about it (referral).